`GET /v1/organizations/spend_limits/effective` is the List Effective Spend Limits endpoint, one of the Claude API's beta organization endpoints. It reports two figures for each member of an organization: the effective spend limit that the member resolves to, and how much the member has spent so far in the period. Only Claude Enterprise organizations can use it, and Claude Console organizations are not supported.

```bash
curl https://api.anthropic.com/v1/organizations/spend_limits/effective \
    -H 'anthropic-version: 2026-10-21' \
    -H "Authorization: Bearer $ANTHROPIC_API_KEY"
```